**Q: I have Identity & Access "Can manage" through my custom role on Claude Enterprise, yet I can't edit the organization-wide system prompt on the "Organization and access" page. Shouldn't Manage cover the whole page?**

It doesn't; Identity & Access unlocks only part of that page. At View or Manage, it opens these sections:

- Single sign-on (SSO/SAML, group mappings, provisioning)
- Verified domains and domain memberships
- IP allowlist
- Session settings
- Restrict organization creation
- Organization merger requests

Other sections of "Organization and access," like the organization name, default capability settings, and the organization-wide system prompt, still require the Owner role. Ask an Owner to make the system prompt change.